**Am I reading this correctly that `default` and `slack_default` under `sources.model` have no fields at all on the Claude Tag Slack workspace resource?**

You are. For the `anthropic_beta_claude_tag_slack_workspace` resource in the Anthropic Terraform provider, the nested schemas for `default` and `slack_default` list no attributes, under `sources.model` and under `sources.instructions` alike.

The other four read-only entries do carry identifiers. `slack_channel` and `slack_parent_channel` each have a `slack_channel_id` starting with `slch_`, and `slack_workspace` has a `slack_workspace_id` starting with `slws_`. The grid channel entry, `slack_grid_channel`, has a `slack` attribute with Slack's own `channel_id` and `workspace_id`.